**Binary first, plugin second, check last**

Getting editor-style diagnostics and go-to-definition for Claude in a Claude Code terminal session takes two installations and one check. Begin by putting the language server binary for your language on your machine. Next, add the matching plugin from Anthropic's official plugin marketplace. Finish by confirming that the language server actually starts. This sequence is the setup procedure for a code intelligence plugin, for example `typescript-language-server` followed by `typescript-lsp`.